**Q: `kubectl` still lists a pod for an agent that our self-hosted Claude Managed Agents server reports as `paused`. Is the status lying?**

The status is accurate but narrower than you expect. `paused` describes only what the server has recorded about that agent's own sessions, so it is no proof that every sandbox is gone. A sandbox can keep running past `paused` for any of three reasons:

- The worker responsible for it lost contact with the server.
- Someone force-stopped its work item. Code running inside the sandbox is able to do this.
- Its session is terminated, archived or deleted.

Because some work can continue, look at which containers or pods are still up after every pause, as you just did. A surviving sandbox may have to be stopped by you directly.